**Post-incident review: one exception, one stranded call (Claude Messages API, async tools, Python)**

*This scenario is illustrative.*

**Setup.** A team adapted Anthropic's Python async tool loop. A slow tool, `run_tests`, was answered with a running result and finished in the background. A quick tool, `list_packages`, read the repository and was answered right away.

**What happened.** The test run finished, and the loop collected its late result (the final result of a call that was earlier marked as running). In the same iteration, Claude's response called `list_packages`, and the team's implementation raised an exception that nothing caught. The loop ended before it stored anything.

**Impact.** Claude's response was lost, and so was the late result that the loop was about to send. The `run_tests` call stayed `running` in the saved history. A conversation in that state can return the `unexpected tool_use_id` error when it is sent again.

**Why cleanup wasn't enough.** Cleanup code runs whenever the loop stops, failed requests and errors during a wait included. It adds unsent final results to `messages`, stops the work of running calls, and ends each of them with a `failed` result, all without an API request. A result that the loop had already taken and then lost was out of its reach.

**Fix.** A tool error now becomes an answer to the call:

```python
try:
    result = {"type": "tool_result", "tool_use_id": call.id, "content": read_packages()}
except Exception as error:
    result = {
        "type": "tool_result",
        "tool_use_id": call.id,
        "content": f"Could not list the packages: {error}",
        "status": "failed",
    }
```

Here `read_packages` is the team's own function. A slow tool that can't start gets the same treatment. Its error text repeats what identifies the work, just as normal `run_tests` output begins with the package's name.